The `required_providers` entry for the Anthropic Terraform provider (beta) has to appear in every module that uses the provider. Modules other than the root repeat the `source` and omit `version`, which belongs in the root module:

```hcl
terraform {
  required_providers {
    anthropic = {
      source = "anthropics/anthropic"
    }
  }
}
```

When a module lacks this entry, `terraform init` tries `hashicorp/anthropic` instead and stops.